Datadog Agent Observability runs entirely in the customer's own Datadog environment. Its Claude Marketplace listing puts it this way: "Everything runs in your Datadog environment, where your metrics, traces, logs, and other telemetry already live." For an organization that already uses Datadog, the monitoring of AI agents therefore takes place where its existing telemetry is kept.